**Finding out when a Managed Agents session on Amazon Bedrock was summarized**

To check whether a session's context was summarized, and when, a client can query the beta List Events endpoint for the event that marks context compaction. Its `processed_at` timestamp gives the moment the compaction was processed. The object is `BetaManagedAgentsAgentThreadContextCompactedEvent`, and the type to filter on is `agent.thread_context_compacted`:

```
GET /anthropic/v1/sessions/{session_id}/events?types[]=agent.thread_context_compacted
```